Replacing a Claude Developer API key before it lapses requires knowing its end date, and there are three ways to learn it. For a key whose lifetime is 3 days or more, Anthropic emails the person who created it ahead of time. In the Claude Console, the API keys table lists each key's expiration. Programmatically, the Admin API's List API Keys and Retrieve API Key operations return it as `expires_at`.